`~/.claude/plugins/config/claude-for-legal/legal-clinic/CLAUDE.md` is the configuration file that the `/legal-clinic:client-intake` skill tells Claude to load before anything else. The skill belongs to the legal-clinic plugin for law school clinics in Anthropic's anthropics/claude-for-legal repository. The file holds the clinic's practice areas, its intake templates (one per practice area if the clinic has several), its supervision style, its jurisdiction and its flag triggers.